# Questions and answers: Capabilities keys in Claude Desktop on 3P

These answers cover managed-configuration keys for Claude Desktop on 3P (third-party). Each key named here sits in the Capabilities category and also works with the Admin Console.

**Which keys relate to Auto mode?**
There are three: `autoModeEnabled` (Allow Auto mode), `autoModeRules` (Auto mode rules) and `autoModeClassifierModel` (Auto mode classifier model).

**Do bypass permissions mode and "Skip all approvals" mode share a key?**
No. `disableBypassPermissionsMode` is named Disable bypass permissions mode, and `skipApprovalsEnabled` is named Allow "Skip all approvals" mode.

**What governs skills and plugins that users add?**
User-created skills fall under `skillCreationEnabled`, user-added plugins under `userPluginUploadsEnabled`, and user-added plugin marketplaces under `userPluginMarketplacesEnabled`. Skill and plugin security scanning is `skillScanningEnabled`, and Disable bundled skills and workflows is `disableBundledSkills`.

**Where is the setting for screenshots of the screen and other apps?**
It is a Quick Entry key, `quickEntryScreenshotsEnabled`. The setting Allow sharing files open in other apps is `quickEntryFileSharingEnabled`, and Default Quick Entry shortcut is `quickEntryDefaultShortcut`.

**Are there keys for incognito chats and Developer Mode?**
Yes. They are `incognitoChatsEnabled` (Allow incognito chats) and `developerModeEnabled` (Allow Developer Mode). Allow keep awake is `keepAwakeEnabled`, and Location metadata is `locationMetadataEnabled`.

**Is the Admin Console required for these keys?**
It is an additional option. An MDM profile, the local configuration file or a bootstrap server can supply a key unless a label in that key's entry says otherwise.